The shell script behind a library's overdue-notice tool saved only the agent's ID, `agent_abc123`. Its author has seen requests with a version number beside the ID and fears that she cannot start a session without one.

She can. When creating a session in Claude Managed Agents (beta header `managed-agents-2026-04-01`), the object form of `agent` works with or without `version`. This raw HTTP request omits it:

```bash
curl -X POST https://api.anthropic.com/v1/sessions \
  -H "Content-Type: application/json" \
  -H "x-api-key: $ANTHROPIC_API_KEY" \
  -H "anthropic-version: 2026-10-21" \
  -H "anthropic-beta: managed-agents-2026-04-01" \
  -d '{
    "agent": { "type": "agent", "id": "agent_abc123" },
    "environment_id": "env_abc123",
    "async_tools": { "type": "enabled" }
  }'
```

To include a version, she writes `"agent": {"type": "agent", "id": "agent_abc123", "version": 1}`. A bare string, `"agent": "agent_abc123"`, is also accepted. With any of these forms, the agent must already have been created through `POST /v1/agents`.